Core diagnostics built on Zoom's Probe SDK are meant to run without an authentication gate. Since the SDK needs no OAuth credentials for them, the partner-built Zoom plugin (anthropics/knowledge-work-plugins on GitHub) tells developers in its probe-sdk skill reference to leave three things off the list of requirements for core Probe diagnostics: account-level OAuth tokens, the `ZOOM_CLIENT_ID` variable and the `ZOOM_CLIENT_SECRET` variable.